# Which pause request fits your platform

A deployment in Claude Managed Agents (beta) is an agent configured to work autonomously, bound to an environment, credentials, initial events and an optional schedule. The request that pauses one comes in three variants. All three are POST calls ending in `/v1/deployments/$DEPLOYMENT_ID/pause`, and they differ in host, authentication and the place where a workspace is named.

**If you call the Claude API directly with an API key,** send an empty POST with the key as a bearer token:

```bash
curl https://api.anthropic.com/v1/deployments/$DEPLOYMENT_ID/pause \
    -X POST \
    -H 'Content-Length: 0' \
    -H 'anthropic-version: 2026-10-21' \
    -H 'anthropic-beta: managed-agents-2026-04-01' \
    -H "Authorization: Bearer $ANTHROPIC_API_KEY"
```

**If you use Claude Platform on AWS,** sign the request with SigV4 using your AWS credentials. The region is part of the hostname, and the workspace travels in the `anthropic-workspace-id` header:

```bash
curl https://aws-external-anthropic.$AWS_REGION.api.aws/v1/deployments/$DEPLOYMENT_ID/pause \
    -X POST \
    -H 'anthropic-version: 2026-10-21' \
    -H 'anthropic-beta: managed-agents-2026-04-01' \
    --aws-sigv4 "aws:amz:$AWS_REGION:aws-external-anthropic" \
    --user "$AWS_ACCESS_KEY_ID:$AWS_SECRET_ACCESS_KEY" \
    -H "x-amz-security-token: $AWS_SESSION_TOKEN" \
    -H "anthropic-workspace-id: $ANTHROPIC_AWS_WORKSPACE_ID"
```

**If you use Google Cloud (Anthropic managed),** write the project and the workspace ID into the URL path, and obtain the bearer token from `gcloud`:

```bash
curl https://claude.googleapis.com/v1/projects/$ANTHROPIC_GOOGLE_CLOUD_PROJECT/locations/global/workspaces/$ANTHROPIC_GOOGLE_CLOUD_WORKSPACE_ID/invoke/v1/deployments/$DEPLOYMENT_ID/pause \
    -X POST \
    -H 'Content-Length: 0' \
    -H 'anthropic-version: 2026-10-21' \
    -H 'anthropic-beta: managed-agents-2026-04-01' \
    -H "Authorization: Bearer $(gcloud auth application-default print-access-token)"
```

A script that moves between platforms can keep the `anthropic-version` and `anthropic-beta` values unchanged, while the URL and the credentials must be swapped.